**Node project, first Claude call through Bedrock**

*New to Anthropic's SDKs:* I write TypeScript and have AWS credentials set up. Which package talks to Claude on Amazon Bedrock, and how do I get global routing?

Use `@anthropic-ai/bedrock-sdk` and its `AnthropicBedrock` client. Global routing comes from adding `global.` to the base model ID:

```typescript
import AnthropicBedrock from "@anthropic-ai/bedrock-sdk";

const client = new AnthropicBedrock({
  awsRegion: "us-west-2"
});

const message = await client.messages.create({
  model: "global.anthropic.claude-opus-4-6-v1",
  max_tokens: 256,
  messages: [{ role: "user", content: "Hello, world" }]
});
```

Watch the SDK version. The latest SDK sends API version `2026-10-21` by default, and models numbered 4.6 or lower, including Claude Opus 4.6 here, don't support it on Bedrock and can return a 400 error. Install with `npm install @anthropic-ai/bedrock-sdk@0` and pin that version so a later install doesn't upgrade it.